**sec-default's second run on `tool.check`**

When a person's plugin may have rewritten a `tool.check` verdict, Claude Code's sec-default mod runs the dispatch once more without the user tier:

```ts
next.to(e, "append")
```

The two runs differ by the user tier alone, so if they disagree and the chain's answer is not the stricter, the user tier rewrote it. The second run's deny or ask, the plain prompt apart, is returned whole, carrying the engine's reason. A stricter answer from the person's plugin, such as a deny over an ask, stands. The refusal then enters the conversation as a tool result, which a person's plugin may still reword at `session.append`.